**From a person's user ID to their activity, chats and sessions**

*I found `user_01WxYzAbCdEfGhJkMnPqRsTu` in the users list. Do I need to translate it before querying anything else?*

No translation is required. The `user_...` IDs from the Compliance API's List organization users endpoint work as-is, though the filter name depends on the endpoint:

- Activity Feed: `actor_ids[]`
- Chats and messages retrieval: `user_ids[]`
- Remote session list: `user_ids[]`

The local session list has no user filter at all. To attribute local sessions to a person, read the `user.id` on each session object and compare it with the ID from the directory in your own code.